A vendor of school timetabling software must decide whether Claude Opus 5 deserves a place in its engineering workflow. The trial set it has assembled consists of small requests, each answered in one turn: rename a field, adjust a label, tidy a function.

Such a set will show little of what distinguishes the model. Claude Opus 5 performs well on easier tasks like single-turn edits, but the difference from prior models is smaller there. It is built for complex agentic coding and enterprise work, with particular strength in long-horizon agentic tasks, where the model works through many steps toward one goal.

A more revealing trial includes the hard jobs: a feature spanning many files, a larger refactor of the room-allocation logic, or end-to-end feature work. For those, the vendor supplies the complete specification up front and lets Claude Opus 5 run, since that is how it performs best.